To have Claude pick a genre for a video topic, an application can put the topic inside `<topic>` tags, list the allowed genres inside `<categories>` tags, and send the result through the Claude API as a user message:

```
Categorize the topic of a video into one of the listed categories:
<topic>Python functions</topic>

<categories>
- Educational
- Entertainment
- Comedy
- Personal vlog
- Reviews
- Storytelling
</categories>
```

A message of this kind is the categorization prompt of a routing workflow, and its answer decides which specialized prompt template the application uses next.